To answer a forwarded refund complaint that will end in a no, three tools and one owner approval are involved: PayPal for the transaction, HubSpot for the customer's contact record, and Gmail for sending. Between the lookups and the send come a policy check, a draft and the owner's review, with no refund approval prompt since no money is going back. A HubSpot note and a report to the owner close it out. This is the order shown in `deny-refund-request.md`, an example for the ticket-deflector skill in Anthropic's Small Business plugin.